**Q: Our team still hasn't settled a couple of positioning debates. What does the Brand Voice plugin do when a draft runs into one of those?**

Tribe AI's Brand Voice plugin calls these open questions: unresolved brand positioning decisions flagged during guideline generation and stored in the guidelines under an "Open Questions" section. The brand-voice-enforcement skill has Claude check for them when generating content. If the content touches one, Claude is to note it and apply the agent's recommendation from that open question unless you specify otherwise. When the question significantly affects the content, the skill also has Claude suggest resolving it.